The Organization page at `platform.claude.com/settings/organization` is where a child organization's UUID for `axt-verify --org` can be read. To see the right value, first switch to the child organization using the account menu at the bottom of the Claude Console sidebar, then open the page. The parent organization's list of organizations in the Console shows the UUID as well. When verifying the Access Transparency transparency log (beta), never copy this value out of the Compliance API responses, because those responses are what is being verified.